Amara maintains a Claude Code mod that remembers which project color a designer picked. It loads the saved choice when a session begins, in a `session.start` hook, and holds it in `$.state`. A designer reports that wiping the conversation to start fresh flips the color back to the default.

The designer ran `/clear`. That command, along with `/resume` and `/branch`, resets a mod's `$.state` to its defaults. `session.start` doesn't fire again after any of the three, so Amara's loading code never gets a second chance to run. The symptom is a value that resets, or a saved value replaced by its default.

The fix is to load the saved value again in a `classic.SessionStart` hook, which puts the designer's choice back into `$.state` after `/clear`, `/resume` or `/branch`.